Priya maintains an internal HTTP wrapper at a publishing house. She is adding a call that removes finished agent sessions on Amazon Bedrock, and she needs to declare which Anthropic-specific headers the wrapper should let callers set, and what type each one has.

The beta Delete Session (Amazon Bedrock) endpoint of the Claude API, `DELETE /anthropic/v1/sessions/{session_id}`, permanently deletes a Managed Agents session and accepts two headers, both optional. The first, `anthropic-version`, is a string. The second, `anthropic-beta`, is an array of AnthropicBeta values. Priya therefore models one as an optional string and the other as an optional list. Anthropic's example request fills them in like this:

```
anthropic-version: 2026-10-21
anthropic-beta: managed-agents-2026-04-01
```